To spare a sales team from confirmations, an administrator permitted all Outlook actions with a single pattern. The reps report that Claude still stops to ask before each email goes out.

The pattern is the cause. In Claude Desktop 18.57950.1 or later, an `allow` in the local Microsoft 365 connector's `toolPolicy` for `"*"` or for a wildcard such as `outlook_*` resolves to `ask` for the send tools, so each call needs approval. The send tools are `outlook_send_mail`, `outlook_send_draft`, `outlook_forward_mail`, `outlook_create_event`, `outlook_update_event`, `teams_send_chat_message`, `teams_send_channel_message`, and `teams_reply_channel_message`.

Only an `allow` that names the tool exactly, such as `"outlook_send_mail": "allow"`, takes effect. It must come from device management (on Windows, `HKLM` machine policy), a bootstrap server that device management names, or the Enterprise Admin Console. Claude then sends in the Claude tab without asking.